An accessibility helper for desktop users answers questions in text and takes over the screen only when asked. Its developer introduced custom tools mid-chat without trouble on `claude-opus-5-6`, but the same approach for the computer use tool returned a 400 error.

In the Messages API beta enabled by `inline-tools-2026-09-15`, the `definition` inside a `tool_definition` object is an ordinary `tools` entry: a custom tool, or an Anthropic-defined client or server tool, with its normal configuration such as `cache_control` and `defer_loading`. Computer use and browser use are excluded during the beta, and the 400 error says so. Declare those two in `tools` instead, setting `defer_loading: true` to withhold them, then surface them with a `tool_addition` block whose `tool` is `{"type": "tool_reference", "name": "..."}`. The header is accepted on the Claude API, Claude Platform on AWS, Claude Models on Google Cloud (Anthropic managed) and Microsoft Foundry.